**What saving shifts to your organization**

Once you save, reviewing the Safety Cases that Anthropic sends is your organization's job, so pick your reviewers as you set up the workspace. The shift happens because the Claude Console turns off Anthropic Human Review as part of the save. That setting is never on in a Claude Platform workspace that uses the Enterprise Frontier Safeguards beta.